# How to handle one work item started by `ant beta:worker poll --on-work` in Go

This procedure builds a Go program that serves a single self-hosted managed-agents work item with the Anthropic Go SDK.

**1. Assemble the tools.** The package `github.com/anthropics/anthropic-sdk-go/v2/tools/agenttoolset` contains the standard `agent_toolset_20260401` tools (`bash`, `read`, `write`, `edit`, `glob`, `grep`), the workdir/skills `AgentToolContext` and the skill-download helper. The toolset is a plain slice, so you can append your own `anthropic.BetaTool`:

```go
tools := agenttoolset.BetaAgentToolset20260401(env)
tools = append(tools, weatherTool)
```

**2. Decide on a sandbox.** The file tools are confined to the workdir, are symlink-aware and need no sandbox. If `bash` stays in the slice, run it in a sandbox, because it is unrestricted.

**3. Create the worker and handle the item.** The worker comes from `github.com/anthropics/anthropic-sdk-go/v2/lib/environments`:

```go
worker := environments.NewEnvironmentWorker(client, environments.EnvironmentWorkerOptions{
	// ...
})
worker.HandleItem(ctx, environments.HandleItemOptions{})
```

`HandleItem` is for an item that is already claimed. It sets up the workdir and skills, runs your tools and keeps the item alive until the session is done. `worker.Run(ctx)` does the same work but also polls the environment for items.

**4. Let the environment supply the identifiers.** The options above are empty on purpose. Empty fields fall back to `ANTHROPIC_WORK_ID`, `ANTHROPIC_ENVIRONMENT_ID`, `ANTHROPIC_SESSION_ID` and `ANTHROPIC_ENVIRONMENT_KEY`, and `ant beta:worker poll --on-work` sets all four.

**5. Choose the concurrency.** By default, calls run one at a time. A higher `MaxConcurrentCalls` lets calls from different session threads run concurrently, and a negative value removes the limit. Raise it only if your tools are safe to call concurrently.

**6. Respect cancellation.** An interrupt or the 325 s limit can cancel a call, so each handler should honor the `ctx` it receives.